Overall Design, subsection 4.1 in protocols from Anthropic's clinical-trial-protocol skill (anthropics/healthcare), states the study phase: Phase 2 or 3 for drugs, Pivotal for devices, or N/A. It says whether the trial is randomized or single-arm and controlled or uncontrolled, gives the blinding level and who is blinded, and sets the allocation ratio and any stratification factors. It also describes each arm, the number and geographic distribution of sites, the enrollment, treatment, follow-up and total durations, and the sample size per arm and in total.